Telemetry matches on a set of header values that the TypeScript SDK for the Claude API has in common with the other Claude SDKs. Because of that matching and that sharing, contributors to anthropic-sdk-typescript are told in the repository's CLAUDE.md file to leave the names of these values as they are: "don't rename one." The values in question are those sent in the `x-stainless-helper` header.